**Are self-hosted sandboxes for Claude Managed Agents generally available? Which platforms, and is there a header?**

They are in beta, and the beta header is `managed-agents-2026-04-01`. Three platforms offer them, all with beta status: the Claude API, Claude Platform on AWS, and Claude Models on Google Cloud (Anthropic managed).

Google Cloud carries one condition worth planning for. On Claude Models on Google Cloud (Anthropic managed), you write the worker yourself. The worker is the process on your side that claims work items and serves sessions, and the one you write there calls the Environments Work endpoints.